**Recovering from an expired Zoom access token**

An expired token makes the Zoom REST API answer HTTP 401 with code `201` and the message "Access token is expired." Recovery means detecting both values, obtaining a new token, setting `Authorization` to `Bearer` plus that token, and sending the request one more time:

```javascript
if (response.status === 401) {
  const error = await response.json();

  if (error.code === 201) {
    const newToken = await refreshAccessToken();
    options.headers['Authorization'] = `Bearer ${newToken}`;
    return await fetch(url, options);
  }
}
```

This logic is the core of a sample function in the Zoom plugin's `common-errors.md` (Anthropic's knowledge-work-plugins repository), called `apiCallWithRetry`.